Denial is the right answer to a paused tool call in Claude Managed Agents (beta) whenever no one is watching the run. In other runs, the decision comes from a person or from a rule of the developer's own, and blanket approval of all paused calls is never acceptable. In C#, that logic lives in a developer-written function, named `Approve` here, whose boolean becomes the `Result` of the confirmation sent to the session:

```csharp
bool allowed = Approve(call.Name, call.Input); // false when the run is unwatched
var reply = new BetaManagedAgentsUserToolConfirmationEventParams
{
    ToolUseID = call.ID,
    Result = allowed ? "allow" : "deny",
};
```